**Choosing a library from the PDF skill's advanced reference**

Anthropic's anthropics/skills GitHub repository includes a PDF skill. A skill is a folder of instructions, scripts and resources that Claude loads dynamically for a specialized task. The file `skills/pdf/REFERENCE.md`, titled "PDF Processing Advanced Reference", holds advanced features, detailed examples and additional libraries that the main skill instructions do not cover. Among those libraries are pypdfium2 for Python and two JavaScript packages, pdf-lib and pdfjs-dist. The choice between them depends on the language and the job.

**If the work is in Python and involves turning pages into images, use pypdfium2.** It is a Python binding for PDFium, the PDF library of Chromium, and it carries an Apache/BSD license. The reference calls it excellent for fast PDF rendering and image generation, and says it serves as a replacement for PyMuPDF.

```python
import pypdfium2 as pdfium
```

**If the work is in JavaScript and produces or changes a PDF file, use pdf-lib.** This MIT-licensed library creates and modifies PDF documents in any JavaScript environment.

```javascript
import { PDFDocument, rgb, StandardFonts } from 'pdf-lib';
```

**If the goal is to display a PDF in a browser, use pdfjs-dist.** This is the package of PDF.js, Mozilla's JavaScript library for rendering PDFs in the browser, under the Apache license. The reference notes that configuring its worker is important for performance.

```javascript
import * as pdfjsLib from 'pdfjs-dist';

pdfjsLib.GlobalWorkerOptions.workerSrc = './pdf.worker.js';
```

| Library | Language | License | Main purpose |
|---|---|---|---|
| pypdfium2 | Python | Apache/BSD | Fast rendering and image generation |
| pdf-lib | JavaScript | MIT | Creating and modifying PDFs |
| pdfjs-dist | JavaScript | Apache | Rendering in the browser |